**Handover notes for the new maintainer of the news-digest bot**

The bot is a Python service that calls `claude-opus-5-6` on the Claude API and runs many web searches per session. It relies on context editing, a beta feature in which the API removes selected content from a growing conversation. Context editing is available on all supported Claude models.

The core call:

```python
import anthropic

client = anthropic.Anthropic()
history = [{"role": "user", "content": "Search for this week's robotics news"}]

response = client.beta.messages.create(
    model="claude-opus-5-6",
    max_tokens=4096,
    messages=history,
    tools=[{"type": "web_search_20250305", "name": "web_search"}],
    betas=["context-management-2025-06-27"],
    context_management={"edits": [{"type": "clear_tool_uses_20250919"}]},
)
```

Three things to know before you change it:

1. **The one-field edit is complete.** An entry that names only the strategy type switches on tool result clearing, which drops the oldest tool results first, and every other option stays at its default. Edits always go in the `edits` array of `context_management`, and the call needs the beta method plus the `betas` value shown.

2. **`history` holds everything.** We append to it, store it and send all of it. The trimming happens on the server before the prompt gets to Claude, so no shortened transcript exists on our side that would have to be reconciled with ours.

3. **Don't add code that rewrites old turns.** Assistant turns can contain `thinking` blocks, which hold Claude's reasoning. Altering an earlier turn in the client can invalidate those blocks in every assistant turn that follows. On models with preserved thinking, server-side context management never invalidates them, which is why the shrinking is left to the API.